**My MCP App renders from my local server, but Claude ignores its tools. Why?**

*I set up the server in my Claude Desktop configuration file. The view shows up, but Claude never calls the `add_item` tool I registered in it.*

The local server is the cause. An app tool is a tool that you register inside a view, which is one rendered instance of your MCP App's UI in Claude. Claude calls these tools only when the view comes from a remote connector. It doesn't call the tools of a view from a local server, and a server in the Claude Desktop configuration file counts as local. Add your server to Claude as a remote custom connector and test on the web. Keep in mind that app tools aren't available in every organization or conversation.